How can you tell that Anthropic received your Enterprise Frontier Safeguards (beta) application? Check the Verification Portal right after submitting. Being told that the organization isn't eligible yet means nothing went out and there is no decision to wait for. A sent application is marked **In review**, and the same page gives the expected timing plus any items to answer or retry. Some companies never see the form, because an already eligible company gets a button like **Accept terms** or **Set up organizations** and moves to Finish setup.